For collaboration among multiple agents, Anthropic's agentic coding tool Claude Code gained a research preview feature in release 2.1.32. Two conditions came with it. It consumes many tokens, which the changelog flags by calling it a "token-intensive feature", and it works only after `CLAUDE_CODE_EXPERIMENTAL_AGENT_TEAMS=1` has been set. The feature is named agent teams.